Right after a test request goes through a linked workspace, a customer's bucket may show nothing new yet. A company on Claude Platform should warn its customer about this in advance, whether the customer uses Amazon S3 or Google Cloud Storage. The wait is expected behavior for a customer's own bucket under Enterprise Frontier Safeguards, where new objects can take a while to arrive.